**Cheat sheet: where `cma-onprem` changes and where it stays on Docker Compose**

Self-hosted Claude Managed Agents used the name `cma-onprem` in release 0.15.0 and earlier, where later releases use `cma-server`. A blanket find-and-replace goes wrong, because the right name depends on the place.

**Change it in the new release's files.** This applies when you upgrade from 0.15.0 or earlier and added your own Compose files or mounts. Edit the new `.env`, `compose.config.yaml`, and Compose files, or the server can't find your files.

| Place | Old | New |
| --- | --- | --- |
| Server's service in your Compose files | `cma-onprem` | `cma-server` |
| Container paths under `/etc` | `/etc/cma-onprem/` | `/etc/cma-server/` |
| Container paths under `/run` | `/run/cma-onprem/` | `/run/cma-server/` |

One more edit involves no renaming. The new release keeps Compose files one level down in `compose`, so relative paths in your own Compose files change, for example from `./bin` to `../bin`.

**Leave it on host paths.** In a `volumes:` line, the part before the first colon is the host path, and the container path follows. If you rename the host path, Docker mounts an empty directory.

**Keep typing it while an old release runs.** When you reload PgBouncer or your provider manages it, the servers need a restart right after a mode change. The command, run in the running stack's directory, is `docker compose restart cma-server`, but on 0.15.0 or earlier it is:

```bash
docker compose restart cma-onprem
```

**Return to it in a rollback.** The Compose service is `cma-onprem` on 0.15.0 or earlier. On 0.14.0 or earlier, the `cma-server-admin` command is also named `cma-onprem-admin`.